**Review notes on a rollback plan for self-hosted Claude Managed Agents**

A team that obtained self-hosted Claude Managed Agents through its Anthropic account team, which handles access requests, drafted a plan to return to its pre-upgrade release, 0.16.x. The deployment runs on Kubernetes with sandboxes on Google Kubernetes Engine (GKE). It uses PgBouncer and the team's own authorization service.

**Draft: "Restore the backup, so the GKE version doesn't matter."** The version matters for both methods. Return to 0.16.x or earlier only if the cluster is still on GKE 1.35, whether you restore the backup or redeploy the old release.

**Draft: "Reuse the current values files."** The old server can't start with a later release's settings. Save a copy of the new values files, which a repeated upgrade overwrites, then put the old server and sandbox values files in the top directory of the old release's archive. The Docker Compose equivalent is to save `.env` and `compose.config.yaml` from the new Compose directory, where they might be the only copy of a secret, and then edit the same two files in the old directory.

**Draft: "Leave clients as they are."** Releases 0.17.0 and earlier can refuse the `self-hosted-2026-12-01` beta. Remove it from the clients while they're stopped.

**Draft: "No PgBouncer changes."** If PgBouncer is 1.26 or later and in transaction mode, releases 0.18.0 and earlier can stall behind it. Leave transaction mode.

**Draft: "Keep the rule that denies part of a memory store."** Releases 0.18.0 and earlier ask the authorization service about the whole store and never about a part. Deny the entire store before rolling back.